# Matching a need to a Claude analytics feature

Claude's Team and Enterprise plans offer several ways to learn how Claude is being used. Three of them answer quite different needs.

**To hear from users in their own answers, use Surveys.** Analytics > Surveys, part of the Analytics settings for Team and Enterprise organizations, sends users short in-product questions about what they're getting out of Claude. People meet a survey as a small card in Cowork or chat. The organization reviews aggregated answers, with response rates and a breakdown by surface and group. Every survey can be exported as a CSV file.

**To feed your own dashboards, use the Analytics API.** An organization on an Enterprise plan can pull the analytics dashboard's usage and engagement metrics into its own reporting tools programmatically. The Primary Owner has to enable the API and create the key.

**To check your personal activity, use Settings > Usage.** A member with a usage-based seat on an Enterprise plan finds this page in Claude on the web or Claude Desktop. It covers only that member's usage. Seat-based users see a different version of the page, and so do users in organizations with FERPA or HIPAA protections.

| Need | Feature | Availability |
|---|---|---|
| User feedback | Analytics > Surveys | Team and Enterprise |
| Metrics in external tools | Analytics API | Enterprise |
| One's own usage | Settings > Usage | Usage-based Enterprise seats |

A manager who asks "Do people find Claude useful?" needs a survey, while one who asks for the dashboard's metrics in a company report needs the API.